**The default prompt cache lifetime: 5 minutes**

The Claude prompt cache has a default lifetime of 5 minutes. An agent loop sends its turns seconds apart, well inside that window, so the cache discount reaches most tokens on every turn. The picture changes when a person waits between turns. In that case, count the gaps between your requests and use them to pick the cache duration.